# Design note: in-product help text for the Verification Portal handoff

Our product runs on the Claude API, and each end customer has a user profile whose ID accompanies their requests. When customers follow an enrollment link to Anthropic's Verification Portal, they leave our interface, so our help text should prepare them for what comes next.

**Describe the card they will confirm.** After login, the portal presents **Link your partner profile**, showing our platform's name, the profile ID, the customer's organization and the invitation's expiry. We will display the profile ID beside our button so customers can compare the two. The text should explain both choices: **Link profile** accepts, while **Skip for now** continues into the portal and links nothing.

**Ask them to check the organization.** A user profile can be linked to only one Anthropic organization. If it ends up on the wrong one, a later attempt from the right one is refused with **This partner profile is already linked to a different organization**. Fixing it takes an admin or owner of the currently linked organization, who unlinks the profile under **Linked accounts**, followed by a new link that we create and send.

**Say where they end up.** Success shows **Profile linked**, and the customer stays in the portal to view the programs open to their organization and apply for them.

**Mention zero data retention only conditionally.** End customers apply for zero data retention (ZDR) from this link only where Anthropic has told the platform that they do. Our text will leave ZDR out unless we receive that notice. If we do, it gets separate help text and separate handling, because ZDR has its own conditions and its own status field.